# Configuration review: putting a gateway in front of Vertex AI for Claude for M365

An admin submitted this plan for Claude's Office add-ins, which currently use Vertex AI direct (users sign in with Google and the add-in calls Vertex AI):

```
Add:     gcp_base_url = https://ai-gateway.example.com/vertex/v1
Keep:    gcp_project_id
Remove:  gcp_region, google_client_id, google_client_secret
Gateway: save each user's bearer token for reuse
Rollout: enter the key in the setup wizard; all users switch at once
```

**Restore the removed parameters.** `google_client_id` and `google_client_secret` remain required alongside `gcp_project_id`. Each user still signs in with Google, with sign-in and token refresh going to `accounts.google.com` and `oauth2.googleapis.com` rather than to the gateway.

**Keep `gcp_region`.** Its value, a Vertex AI region or `global`, still names the region in the request path. The add-in retains the Vertex AI request format and swaps `https://<region>-aiplatform.googleapis.com/v1/...` for:

```
<gcp_base_url>/projects/<project>/locations/<region>/publishers/anthropic/models/<model>:rawPredict
```

The gateway also needs to handle `:streamRawPredict`, which streaming responses use.

**Drop the token storage.** What arrives as `Authorization: Bearer` is the user's own Google OAuth token, with the `cloud-platform` scope. The gateway should forward it to Vertex AI and keep no copy. The headers to expect are `authorization`, `content-type`, `accept` and `user-agent`.

**Correct the rollout.** Until the setup wizard accepts `gcp_base_url`, edit the generated manifest URL by hand or deliver the key per user through a bootstrap endpoint. Users won't all switch together either: those who connected before the key was set stay on their direct connection until they log out and sign in again.